Claude Tag domain entries, the Bundle rules that allow or block Claude's requests to hosts, don't wait for a new conversation when they change. A change reaches existing Slack threads and new ones within about a minute, so work that Claude has in progress is affected. Plan for that when adding, updating, or deleting entries through the Claude Tag API, which is in beta and available only to Claude Enterprise organizations.